**Q: Is there some way to patch a message that's already stored in a Claude message thread? The async tools steps for leaving out a response have me modify my last `user` message.**

No patch exists. A Messages API message thread (the `thread` field, beta header `message-threads-2026-08-12`) is append-only, so a later request can't change an earlier message; a continue request only adds what came after the previous response. When your async tool conversation leaves out one of Claude's responses and you need to change the `user` message you sent last, make the edit in your own copy of the conversation. Then replay that edited copy, with `system` and `tools`, in a request carrying `"thread": {"type": "create"}`, and continue from the new response's `id`.